To let a Claude Fable 5 agent show progress updates, partial results or verbatim content before its task finishes, a tool needs just one input: the text to display. A single required string field, `message`, holds it. The JSON below declares such a tool and names it `send_to_user`:

```json
{
  "name": "send_to_user",
  "description": "Display a message directly to the user. Use this for progress updates, partial results, or content the user must see exactly as written before the task finishes.",
  "input_schema": {
    "type": "object",
    "properties": {
      "message": {
        "type": "string",
        "description": "The content to display to the user."
      }
    },
    "required": ["message"]
  }
}
```